**Hook coordination in plugin-dev's command-development skill**

Hook coordination, in the command-development skill of the plugin-dev plugin, means designing Claude Code slash commands that work with plugin hooks. The skill makes four points. Hooks execute automatically on tool events. Commands can prepare state for hooks to process. A command should document the hook behavior it expects. It should also guide Claude on interpreting hook output. For examples of commands that coordinate with hooks, the skill points to its file `references/plugin-features-reference.md`.